If all requests to Claude Platform on AWS fail with the message `"Outbound web identity federation is disabled for your account"`, the remedy is a one-time step at the AWS account level. A team that uses two AWS accounts performs it twice, once in each. The step enables outbound web identity federation with this command:

```bash
aws iam enable-outbound-web-identity-federation
```